The Close MCP server is described in its Claude marketplace listing as "a secure, standardized interface that lets Claude directly access and interact with your Close data." MCP is short for Model Context Protocol, the protocol through which the server links Close CRM to Claude. According to the listing, the point of this link is that Claude can use Close as a trusted system of record.